**Skipping file checkpoints for a single Claude Code session**

Claude Code has two controls that can switch off the file snapshots behind `/rewind`, and neither can undo the other's "off". If the `fileCheckpointingEnabled` setting has disabled checkpointing, the environment variable can't re-enable it, and if the variable has disabled it, the setting can't either. When you want checkpointing off for just one session, the control to use is that variable, named `CLAUDE_CODE_DISABLE_FILE_CHECKPOINTING`.